Hundreds of expense line items can be analyzed without the model ever reading them in raw form. A Claude Cookbook example from November 24, 2025 showed how: `claude-sonnet-4-6` wrote code that retrieved the records, parsed their JSON, filtered on status, added up amounts per category and checked them against budget limits, all in the code execution environment. Keeping the raw data and metadata out of the context window was the main benefit that the example demonstrated for Programmatic Tool Calling (PTC), the Claude API technique behind it.